**The bootstrap endpoint's request log in Office agents deployments**

The bootstrap endpoint, which an organization stands up for a direct provider deployment of Office agents (Amazon Bedrock, Google Vertex AI, or a gateway), receives the user's Entra ID token as a Bearer header. Its request log can therefore be correlated with an add-in session to attribute that session to a user. It is one option alongside Entra sign-in events and gateway access logs, and it matters because OpenTelemetry spans in this mode have no `user.email` or `user.account_uuid`.